Kwame, a release engineer, has pushed a branch and is waiting on a slow CI run, the automated build and test pipeline. He keeps switching back to Claude Code to type "check the build again," intending to have Claude deal with any failure once the run ends.

Loop in Claude Code is made for this kind of waiting. It runs a prompt on an interval between turns, and the interval is either fixed or self-paced. Its purpose is polling something external, such as a CI run or a deploy, and acting when the state changes. Kwame can put his check into a loop with a prompt along the lines of "check the CI run, and if it has failed, look into the failure."

A fixed-interval loop keeps running until he asks Claude to cancel it or seven days pass. Escape stops a self-paced loop while it waits.